**When the error message's suggested fix doesn't apply**

Following the advice in a Claude Messages API error can fall short. For a wait tool displaced mid-conversation, the message names removing the block that took its name, but that option is open only if Claude never called the new tool. Once calls exist, rename the tool in each defining block and in those calls. Referencing `wait` again won't recover the async wait tool until the rename or removal is made. The block at fault is a `tool_addition` that defines a custom tool named `wait`.